Version 1.61.0 of the Anthropic Ruby SDK, dated 2026-08-07, added support for four things: session budgets, the advisor tool, pinned inference location, and skills auto-loading from GitHub. The advisor tool was not new to the SDK at that point, since version 1.32.0 had added it as a beta on 2026-04-09. A Managed Agents budget's amount is expressed in cents, so "500" means $5.